**Webhook events for external key and storage failures in Java**

Failure and recovery notifications reached the Anthropic Java SDK as webhook events in two steps: external keys on 2026-11-17 with version 3.10.0, and external storage on 2026-11-23 with version 3.13.0. Before either of these, on 2026-11-09, version 3.7.0 had introduced an event for updates to a user profile's program status. Organization webhook endpoints accept that event under the name `user_profile.program_status_updated`.